**Which terms cover resuming paused turns?**

The ability to resume a paused Claude turn is a beta feature, so the Beta Services section of the Service Specific Terms applies to it, together with your agreement with Anthropic, for example the Commercial Terms of Service. Turning it on also changes which instructions to follow: where another feature has its own steps for a stop, the resumption rules take their place on that request. The feature is Resumable Messages, with the beta header `resumption-2026-10-08`.